An admin preparing staff for the retirement of Standard and Premium seats on Claude Enterprise has one action to pass along to everyone. When Anthropic's conversion to the Claude Enterprise seat, whose usage is billed at API sticker price, has finished, each person should sign out of Claude and then sign in again. Administrators are not exempt: the Primary Owner and Owners perform the same logout and login as ordinary Users.